Reviewing process activity on a pilot laptop, security analyst Wen spots a program called `claude.exe` running from a user's profile and making network connections. It is outside the app package she approved, so she asks whether it belongs there.

It does. On Windows, Claude Desktop runs Chat conversations, Cowork tasks (Cowork is its agentic workspace) and Code sessions through an agent helper named `claude.exe`. The helper is a separate executable signed by Anthropic. It runs during conversations, tasks and Code sessions, and it connects to the organization's Claude for Government host. The location is also expected: with the standard installer, Claude Desktop downloads the helper and places it under each user's profile instead of inside the package. If path-based or executable rules apply on her devices, Wen should allow the helper by publisher.